**An `invalid_request_error` in batch results after adopting threads**

If a Message Batches item ends with `invalid_request_error`, check whether its request was built for a message thread (beta, header `message-threads-2026-08-12`). Batches don't support that feature of the Claude API. Token counting doesn't either, and it responds with a 400 error. To learn the size of such a conversation, submit every message plus `system` and `tools` for counting. In both cases the field that triggers the rejection is `thread`.